"Covered," as a mark on a Claude Code or Cowork feature, has a narrow meaning for a Claude Enterprise organization with the HIPAA configuration applied. It says only that the organization's Business Associate Agreement (BAA) with Anthropic applies to the feature, so members can use it to process protected health information. The mark doesn't decide whether the feature should be allowed. That choice, for bypass permissions mode for example, belongs to the organization.